**Q: Python tool loop, Messages API. What do I change to stream tool calls?**

Find the place where your loop sends its request to Claude, and replace `client.messages.create(...)` with `client.messages.stream(...)`. The response then arrives as a series of events instead of one finished object, which lets your code react while Claude is still writing.

One caveat on versions: this pattern is taught in a Claude Academy lesson recorded in September 2026, whose code uses Claude Sonnet 5 (`claude-sonnet-5`). Your results may differ on newer models.